**Beginner question: what's the difference between "adaptive" and "extended" thinking, and which should I use on Claude Opus 4.6?**

Use adaptive thinking. The difference is who decides how much the model thinks. With adaptive thinking, Claude Opus 4.6 decides for itself, and you steer that decision through the effort parameter, which defaults to `high` for this model on the Claude API. Extended thinking is the manual mode from earlier models, where the developer sets `budget_tokens`.

On Claude Opus 4.6, adaptive thinking is supported and extended thinking is deprecated. If you come across an older example built around `budget_tokens`, it is showing the deprecated mode, and new code for Claude Opus 4.6 should rely on adaptive thinking and effort.